A regulatory affairs manager wants a draft brief waiting whenever he saves a new rule, without starting the job himself.

A scheduled task in Claude Cowork does this. He creates `Regulatory/Watch` next to `EU-AI-Act`, gives Claude access to the parent `Regulatory` folder, and either opens Scheduled in the sidebar or asks Claude:

```
Set up a scheduled task for weekdays at 9am: check Regulatory/Watch for any new file, run /applicability-brief on it against our product descriptions and policies in Regulatory/EU-AI-Act, and write the applicability brief and action table to a subfolder named for the regulation.
```

Here `/applicability-brief` is a custom skill he saved earlier, carrying his jurisdictions and memo format. Because the task uses a folder on his computer, the computer must stay on and awake with the Claude desktop app open so Claude can access it.